A program in the Claude Console, such as the Cyber Verification Program that Anthropic issues to an approved organization, covers only API traffic from workspaces that meet the program's requirements. Being issued to the organization does not extend it to all of the organization's API traffic. Requests from a workspace with an unmet requirement fall outside the program until that requirement is fixed.